**The `name` and `body` fields of a peer origin**

`name` and `body` are the two fields of a `peer` origin that a TypeScript Agent SDK app renders when it shows a peer message, meaning a message from a teammate, a subagent or another Claude Code session. `name` is the sender's display name. `body` is the text between the `<cross-session-message>` or `<agent-message>` tags in `message.content`. Both require Claude Code v2.1.205 or later. `body` can be absent, and the app then renders the message text as plain text, with its tags and any notes. Versions before Claude Code v2.1.299 need that plain-text rendering for every peer message.

```typescript
// messageText is the text from message.content
function peerText(origin: { body?: string }, messageText: string) {
  return origin.body ?? messageText; // Claude Code v2.1.299 or later
}
```